`./scripts/comment-on-duplicates.sh` is the comment script that the dedupe command in the anthropics/claude-code repository uses in its fifth and final step. After the duplicate candidates for a GitHub issue have been filtered, Claude posts them with:

```
./scripts/comment-on-duplicates.sh --potential-duplicates <dup1> <dup2> <dup3>
```

The duplicates follow the `--potential-duplicates` flag. The three placeholders match the command's goal, stated in `.claude/commands/dedupe.md`, of finding up to 3 likely duplicates.